**I'm hardcoding "output.png" when saving what Claude generates. How do I keep the real filename?**

Ask the Files API for it. Each file that the Claude code execution tool returns is identified by a `file_id` in the tool result, and the file's metadata holds its name. With the Python SDK, saving takes three calls:

```python
import anthropic

client = anthropic.Anthropic()

def save_generated_file(file_id: str) -> None:
    file_metadata = client.files.retrieve_metadata(file_id)
    file_content = client.files.download(file_id)
    file_content.write_to_file(file_metadata.filename)
    print(f"Downloaded: {file_metadata.filename}")
```

`retrieve_metadata` supplies `filename`, `download` fetches the content, and `write_to_file`, called on the downloaded content, writes it locally under that name. Call the function once per ID when a response returns several files.